The `page` parameter takes the opaque cursor that the Claude Enterprise Spend Limits API returned as `next_page` in the previous response. It applies to `GET /v1/organizations/spend_limits/effective` and `GET /v1/organizations/spend_limit_increase_requests`, whose responses hold up to `limit` rows. Send the cursor unchanged and repeat until `next_page` is `null`. A cursor is bound to the filters that issued it, so pairing an old one with a changed `user_ids[]`, `period[]`, `status[]` or `actor_ids[]` returns a 400, "cursor does not match current query parameters". A new sequence then has to start from the first page.